The head of IT security at a manufacturer is reading up before a rollout of an AI assistant in the company's office apps. She has two questions: can the company encrypt the assistant's data with its own keys, and can it keep the assistant away from certain labeled content?

Anthropic addressed both on December 16, 2026, among the controls it described for the Claude add-ins for Microsoft 365 (Claude for Excel, PowerPoint, Word and Outlook) on Claude Enterprise plans. A security team can encrypt add-in data with customer-managed keys, meaning encryption keys that the customer manages. The second control has a condition: the organization must use Microsoft Purview. If it does, it can choose which sensitivity labels are off limits. The manufacturer, if it uses Purview, would pick the labels to exclude.